Ticket sales spike on concert days, so the developer of a box-office assistant names a main Claude model and two spares in each request. Once the assistant began starting slow seat-hold jobs that report back later, the Messages API started refusing requests, although the main model handles such jobs.

The message is a 400 `invalid_request_error` containing `uses async tools, which that model does not support`. A request uses async tools when it has the wait tool, a running result, or a late result, and this error means that a model in its `fallbacks` list doesn't support them.

The developer goes through `fallbacks` one entry at a time. Each model without async tool support is either removed or replaced with a model that supports async tools. If no entry is left afterward, the request leaves `fallbacks` out altogether.